The backend lead of a municipal library's e-book lending app wants deployment jobs to stop borrowing a colleague's credentials and get machine identities of their own. Her setup script is refused, and a freshly issued admin key is refused as well.

Replacing the key cannot help. In Anthropic's Admin API (`/v1/organizations/*`, for managing the organization), the endpoints for service accounts, federation issuers and federation rules reject every API key, `sk-ant-admin...` keys included. They require an OAuth token with the `org:admin` scope. The SDKs and the `ant` CLI read it from `ANTHROPIC_AUTH_TOKEN`; raw HTTP sends it as `authorization: Bearer`.

```bash
ant auth login --profile admin --scope "org:admin" --base-url https://api.anthropic.com
ant profile set base_url https://api.anthropic.com --profile admin
unset ANTHROPIC_BASE_URL ANTHROPIC_API_KEY
export ANTHROPIC_AUTH_TOKEN=$(ant auth print-credentials --profile admin --access-token)
```

`ANTHROPIC_API_KEY` is unset because the SDK and CLI prefer the key when both exist. Tokens are short-lived, so she repeats the export after a 401.